The Fireflies connector for Claude includes a set of tools for reading and finding meeting content. Six of them have names that begin with `fireflies_get_`: `fireflies_get_transcript`, `fireflies_get_transcripts`, `fireflies_get_summary`, `fireflies_get_active_meetings`, `fireflies_get_analytics` and `fireflies_get_soundbites`. The other two in this group are `fireflies_search` and `fireflies_fetch`. All eight appear in the tool list of the connector's Claude marketplace listing.